An administrator who searches claude.ai for a switch that enables tunnels to private Model Context Protocol (MCP) servers will not find one. Enablement is in Anthropic's hands and happens one organization at a time. Two further conditions apply: the organization must be on the Enterprise plan, and its compliance configuration must not be one that excludes tunnels. These are the access rules for MCP tunnels in Claude Enterprise.